Raúl's cluster reached GKE 1.37.2-gke.1325000 halfway through a migration, and no session gets a sandbox. An Agent Sandbox type behind his Claude Managed Agents sandboxes still records `v1alpha1` as a stored version.

His notes show that the empty patch (`--type=merge -p '{}'`) reached every object in the cluster on 1.36.3-gke.1767000 or a later 1.36 version. As cluster administrator, he runs once:

```sh
for type in sandboxes.agents.x-k8s.io sandboxclaims.extensions.agents.x-k8s.io sandboxtemplates.extensions.agents.x-k8s.io sandboxwarmpools.extensions.agents.x-k8s.io; do
  kubectl patch crd "$type" --subresource=status --type=merge -p '{"status":{"storedVersions":["v1beta1"]}}'
done
```

GKE retries its update about once a minute and is done when `kubectl api-versions` prints `v1beta1` alone. A `cma-sandboxes` release that never got its `v1beta1` upgrade then needs a separate reinstall procedure.

Had the empty patch missed any object, Raúl would ask Google Cloud support first: objects still stored as `v1alpha1` mean this command could leave every object of their type unreadable.